On-call engineers ask a chat assistant about outages, and the incident log changes by the minute. The developer's workaround pastes the latest log dump into every prompt. It goes stale quickly and crowds out the conversation.

Tool-based search on the Claude Messages API suits real-time lookups and dynamic RAG (Retrieval-Augmented Generation). The developer defines a custom tool, and Claude calls it with a query:

```python
incident_tool = {
    "name": "search_incidents",
    "description": "Search the live incident log",
    "input_schema": {
        "type": "object",
        "properties": {"query": {"type": "string", "description": "The search query"}},
        "required": ["query"],
    },
}
```

The Python application passes it in `tools`, runs the search, and replies with a `tool_result` whose content consists only of `search_result` blocks. Each has a `source`, a `title` and text `content`, plus `"citations": {"enabled": true}` so answers cite the incident. The tool should send back just the most relevant entries, because returning everything risks context overflow.